Websites, one-pagers, proposals, reports and social content can be built in one place alongside presentations, without moving to a separate platform for each format. The product that covers these five formats in addition to slides is Gamma, an AI content creation platform that is available through the Claude Marketplace.